A tool call held for approval leaves a Claude Managed Agents session (beta) idle until the user responds. From a terminal, the way to respond is `ant beta:sessions connect` in Anthropic's `ant` CLI, which attaches to the existing session and lets the user allow or deny the call:

```sh
ant beta:sessions connect "$SID"
```

To recognize this state among the session's events, look at the `session.status_idle` event. A session waiting on the user reports `stop_reason.type: requires_action` there.